The Approve Spend Limit Increase Request endpoint (beta, Claude API) has two effects on stored state. First, it writes a per-user spend limit for the requester, meaning the member who submitted the increase request, at the value given in the `amount` body parameter. Second, it transitions the request itself to the status `approved`. For example, posting `"amount": "50000"` to `/v1/organizations/spend_limit_increase_requests/{spend_limit_increase_request_id}/approve` in a USD organization gives the requester a $500.00 per-user limit and marks the request approved.